Full access to Claude support covers three resources: all help documentation, Fin (Anthropic's AI support bot), and further assistance from the human Product Support team. It belongs to subscribers on the Claude Pro, Max and Ultra plans, to owners of Team and Enterprise plans, and to Console Admins. The Product Support team assists these users through the support messenger, since Anthropic offers neither phone nor live chat support.